"Deploying Claude across your organization," Anthropic's guide, gives two-part advice about champions, the people who build with Claude Cowork ahead of those who follow. An organization should first give champions room to build. It should then provision their work, with the aim, in the guide's words, that "everyone after them has a leg up." The advice appears in the chapter "Leveling up with Claude Cowork."